**Finding out who overrode the proxy, and whether GitHub got it**

Two teams at a game studio manage the same laptops. Sana suspects that the other team's policy file changes the proxy for sessions in Claude Desktop on 3P (third-party inference). She also wants to know whether the built-in GitHub connector goes through a proxy.

Both answers are in `main.log` in the app's logs directory. When Claude Code managed settings supply proxy variables such as `HTTPS_PROXY`, `HTTP_PROXY` or `NO_PROXY`, the log has a line that names the variables set or replaced and the settings file they came from. That tells Sana which file is responsible.

For the connector, she searches for this text:

```
[github-mcp] bundled server connected
```

If that line lists `HTTPS_PROXY` under `envKeys`, the app handed a proxy to the built-in GitHub connector.